**Timeline of a Claude Community Ambassador's Membership**

The Claude Community Ambassadors program is Anthropic's program for those who build and lead the Claude community in their city. Its members host local events, connect builders with one another, and work in partnership with Anthropic to shape the future of Claude. A membership moves through the following stages.

**Application.** The candidate fills in an application that describes their background and experience and explains why they want to build a local Claude Community.

**Review and screening.** Every application is reviewed by Anthropic, and qualified candidates receive an invitation to a short screening call.

**Joining.** Once accepted, the new Ambassador signs the Ambassador Agreement, joins the program's private Slack, and begins planning a first event.

**Each month.** API credits arrive from Anthropic monthly, intended to power the Ambassador's demos. In this active period the Ambassador runs live demos, prototypes ideas, and passes on what they know to their community.

**Continuing.** Membership is ongoing, on the condition that the Ambassador keeps hosting events and stays engaged.

**Stepping away and returning.** An Ambassador whose circumstances change can leave the role. The way back is to reapply, which they can do when they are ready.